**Event types accepted by `enabled_events`**

`enabled_events`, the list of event types delivered to a Claude API organization webhook endpoint, accepts seven event types in total. Three of them are `external_key.failed`, `external_key.recovered` and `external_storage.failed`. The list is set through `POST /v1/organizations/webhooks/{webhook_endpoint_id}`, where a non-empty list replaces the entire existing set. Organization webhook endpoints are in beta behind `anthropic-beta: webhooks-2026-10-07`, are turned on by Anthropic for each organization, and are not available with HIPAA readiness enabled.